**Feature flags toggle which tools our agent gets, live, during a session. Any conflict with returning thinking blocks to Claude Mythos 5.2?**

There is one, if the flags alter the `tools` parameter. Claude Mythos 5.2 has preserved thinking, and `tools` is part of the prefix that the prefix check compares for each thinking block you send back. Adding a tool, removing one, or merely rewording one mid-conversation fails the check on the thinking already there. Gaining tools because an MCP server connected has the same effect. Stop changing `tools` once the conversation has started, and add or remove tools in a system message instead, meaning an entry with `role: "system"` in `messages`.